A pest-control advice service notices one reply that reads as if it had forgotten how the earlier plan was reasoned. Logs show that the requested Claude model refused that turn and a fallback model answered in its place.

This is expected under preserved thinking, which determines what thinking blocks (reasoning from earlier turns) a model can use. None of the permitted fallback models can read the refusing model's thinking, so the fallback replies without it.

The loss lasts only while the fallback model is answering. Once the conversation is back on the model the service asked for, Claude reads the thinking of both models. The developer should therefore keep sending the whole conversation, in one history, without removing the original model's thinking. One caution: a turn that holds a `fallback` block has its own rule about which blocks to leave out.